# Microsoft 365 and Oracle NetSuite compared in Claude for Manufacturing

Two of the four connectors supported by the Claude for Manufacturing plugin are set up the same way: the user enables them in Claude's connector settings. They are Microsoft 365 and Oracle NetSuite, and their setup rows add different notes.

| | Microsoft 365 | Oracle NetSuite |
|---|---|---|
| Where it is set up | Claude's connector settings | Claude's connector settings |
| Action | Enable the Microsoft 365 connector | Enable the Oracle NetSuite connector |
| Note in the setup row | "Documents, mail and the export folder" | "Read and write; the sign-in picks your account, so there is no account ID to enter here" |

The Microsoft 365 note describes coverage, naming documents, mail and the export folder as what the connection reaches. The NetSuite note describes access and identity. That connector writes as well as reads, and the user supplies no account ID, since signing in selects the account.

Both rows belong to the setup table in `known-systems.md`, a reference file of the plugin's `custom-connector` skill. The table's other two rows cover Infor M3 and Autodesk Fusion, which complete the set of four supported connectors. The file directs the `onboarding`, `custom-connector`, `design-space-explore` and `rfq-to-quote` skills to reproduce the relevant row word for word. The same direction applies whenever Claude answers a user who asks "which systems can you reach". Identical text appears in the plugin's README, so a plant comparing the two places will find the same steps.